**Has any customer said Claude's Explore page actually helps, or is that just Anthropic's view?**

A customer has. Anthropic's December 9, 2026 announcement of Explore, the page for finding artifacts (tools and dashboards made by describing them to Claude) that coworkers share, quotes Kyle Jiang, Lead AI Architect, AI Apps & Platform at Klaviyo. Jiang said: "Explore has meaningfully helped us search and manage artifacts across the enterprise. Klaviyos can now easily find useful dashboards and custom tools created by other teams and build their own versions instead of starting from scratch."